**How do I get Claude Cowork to use my local notes and save the account brief next to them?**

I've got call notes, a 10-K PDF and an account plan sitting on my laptop. How does Claude get at those, and where does the result end up?

**Answer:** Set a working folder, which is a folder on your machine that Claude reads from and writes to. Drag the files you'll use into one folder, then point Claude at it. For an account named Northwind, it might look like this:

```
Accounts / Northwind
  last-call-notes.docx
  northwind-10K-FY25.pdf
  account-plan.docx
```

The folder then shows in Cowork's chat bar as `Accounts / Northwind`. Claude reads those files in place, and when the brief is finished, it writes the brief back to that same folder beside your notes.